# Where to put your sign-in when Claude Code ignores variables in `env`

Claude Code ignores certain variables in `env`, and one of its messages on that subject tells you where your sign-in belongs. The two accepted locations it points to are the shell and `~/.claude/settings.json`. Look for the words `set your own sign-in in your shell or ~/.claude/settings.json` to identify the case. Like most Claude Code runtime messages, it holds for the CLI, the Desktop app and cloud sessions.